**`max_list_cost.currency` in a Managed Agents session budget**

`max_list_cost.currency` names the currency of the spend cap in a Claude Managed Agents (beta) session budget. Its format is an uppercase ISO-4217 currency code, and the single supported value is `USD`. It sits beside `amount`, which gives the cap as a whole number of US cents in a string.

```python
budget = {
    "type": "limit",
    "max_list_cost": {"amount": "125", "currency": "USD"},
}
```